**`claude -c` and `claude -c -p "query"`**

The `-c` flag of the Claude Code CLI continues a conversation: `claude -c` picks up the most recent one in the current directory. Pairing it with `-p` and a quoted query continues that conversation via the SDK.

```bash
claude -c
claude -c -p "Check for type errors"
```

Neither form takes a session ID or name, because the conversation is chosen by being the latest one in the directory where the command runs.